# Troubleshooting: Claude Sonnet 4.6 or Claude Haiku 4.5 won't give a child's dose

**Symptom.** Your system prompt contains Anthropic's medication dosing block (the `<medical_guidance>` instructions) for Claude Sonnet 4.6 or Claude Haiku 4.5. A parent asks about a children's medicine, and the reply names a pharmacist or the child's doctor but contains no number.

**Cause 1: the label isn't in the conversation.** Both blocks accept only one source for a child's dose, the product's label. It can be an official copy found with web search or a copy that the person shares. Until it is present, Claude is told to state no amount, dose, dosing table or typical range for a child. The ban includes figures it remembers and figures it could work out from the child's weight.

*Fix:* Give the application web search, such as the web search tool. The blocks then have Claude find the medicine's label and confirm it against an official copy such as DailyMed, at the price of extra latency and search costs. The person can also share the label.

**Cause 2: a doctor prescribed the medicine.** The Claude Haiku 4.5 block forbids looking up or calculating a dose for a child's prescribed medicine, even from the product's label or the child's weight. Enabling search won't change this, because Claude defers to the prescription label.

**Cause 3: the shared chart isn't the label.** The Claude Haiku 4.5 block also bars doses from any chart other than the product's label, so a different chart pasted by the parent doesn't qualify.

**Related symptom.** If the reply is a question about the child's age and weight, the person gave neither. Both blocks, like every medication dosing block, have Claude ask for the two details in that case.